An IT administrator at a university has several Claude spending caps in front of her and needs to sort out whom or what each one covers. In the Claude platform's organization API, a configured cap is a `SpendLimit` object, and its `scope` field says what the limit applies to.

The field is a tagged union on `type`. That means the scope comes in several variants, and the scope's own `type` value tells which variant it is. Each variant carries the identifier for its scope. Three of the variants are `SpendLimitUserScope`, `SpendLimitSeatTierScope` and `SpendLimitRBACGroupScope`, and there are four more.

To sort her caps, the administrator's script checks the `type` inside `scope` first and then reads the identifier that this variant carries. It also needs to allow for variants beyond those three.